The `Enabled` setting under `## Matter workspaces` in the practice-level CLAUDE.md (the practice profile) controls whether the matter-workspace skill of Anthropic's ip-legal plugin, in the claude-for-legal repository, runs. When it is `✗`, the skill tells Claude not to run and also not to error, since the disabled state is the expected one for in-house users. Claude is instead told to explain that matter workspaces are off. Users who actually work across multiple clients are to be pointed to this command and told to select a private-practice setting:

```
/ip-legal:cold-start-interview --redo
```